# Troubleshooting MCP Sampling: the result came from a different model

**Applies to:** Model Context Protocol (MCP) servers using Sampling, the feature for requesting model completions via the client. It is deprecated as of protocol version `2026-07-28`, and new implementations SHOULD NOT adopt it.

**Symptom:** The server hinted at `claude-3-sonnet` and supplied a system prompt, but the reply does not seem to reflect either.

**Check the result first.** A sampling result reports `role`, `content`, `model` and `stopReason`. The `model` field names the model that actually generated the message:

```json
{
  "role": "assistant",
  "content": { "type": "text", "text": "The message content" },
  "model": "gemini-1.5-pro",
  "stopReason": "endTurn"
}
```

When parsing it, handle `content` in both forms: a single block, as above, or an array of one or more blocks, as with multiple tool uses or mixed content. `stopReason` is given if the reason is known.

**Cause 1: the hint was mapped.** This is permitted behavior. A client MAY translate hints into equivalent models from another provider. One that has Gemini but no Claude access might turn the Sonnet hint into `gemini-1.5-pro` on the basis of similar capabilities.

**Cause 2: the system prompt was changed.** `systemPrompt` is an optional request. The client MAY edit or ignore it and does not have to report that to the server.

**Why an exact name cannot be forced:** the client might not have that model, or might favor a different provider's counterpart. MCP therefore replaces selection by name with preferences, which pair abstract capability priorities (`costPriority`, `speedPriority`, `intelligencePriority`) with optional hints. The server can adjust those values, but the final choice stays with the client.